One PHP host runs two jobs for a freight company. An invoice reader uses the `ANTHROPIC_API_KEY` set on the machine, and a shipment summarizer must authenticate with its own token. The summarizer's author used to clear the key variable before building the client, because the machine's key kept going out alongside the token.

That workaround is unnecessary in the Claude API's PHP SDK release for API version `2026-10-21`. When exactly one of `apiKey`, `authToken`, or `credentials` is passed to `Anthropic\Client`, the client uses it. It reads no credential from environment variables or from a profile on disk.

```php
// ANTHROPIC_API_KEY is set in the environment
$client = new Client(authToken: $token);
```

This client sends the token alone. Earlier versions of the SDK added the environment's key to the same request. The line that clears the variable can be deleted once the upgrade is in place.